Workforce operations gets more attention than any other area in one retail solutions provider's rollout of Claude Enterprise, even after expansion into marketing, communications and other functions. Beyond that priority, the stated intention is to use Claude on operational opportunities throughout the business. The company, profiled in an Anthropic case study, is Advantage Solutions.